The Replit plugin in the Claude marketplace, which is Replit's MCP (Model Context Protocol) server for creating, updating, and managing full-stack web and mobile applications from Claude, lists five tools. In the order shown on the listing, they are:

```
create_app_from_prompt
resolve_app_by_name
update_app_using_prompt
ask_question
import-claude-design-from-url
```

Four of the names separate their words with underscores. The fifth, `import-claude-design-from-url`, uses hyphens.